# Briefing: What a Finished S&P Global Funding Digest Slide Requires

**Subject.** The funding-digest skill sits in the partner-built S&P Global plugin in Anthropic's GitHub repository anthropics/financial-services. Its deliverable is a one-slide PPTX briefing on recent funding activity, drawn from S&P Global Capital IQ data. This briefing covers the skill's requirements for that slide.

**Preparation.** Before generating the PowerPoint, Claude is instructed to read a nested skill, a second instruction file that covers slide creation:

```
/mnt/skills/public/pptx/SKILL.md
```

That file has a sub-reference, `pptxgenjs.md`, which is to be read for creating a slide from scratch.

**Content.** Three elements make up the slide: key takeaways, valuation data and Capital IQ deal links. The links allow quick drill-down, since each deal points to its Capital IQ profile.

**Subsidiaries.** A company whose `status` field in `get_info_from_identifiers` reads `"Operating Subsidiary"` is owned by a parent and returns zero funding rounds. It is not queried for funding, and the digest notes it as context with wording like "acquired by [Parent]".

**Disclaimer.** The footer must include this text:

> "Analysis is AI-generated — please confirm all outputs"

The skill labels the disclaimer mandatory and specifies its form as a prominent yellow banner at the bottom of the generated slide. It states that the disclaimer is not optional and that the report is incomplete without it. The plugin's README adds that its skills are provided as-is and that generated outputs and data are not guaranteed to be correct.